A real estate agent sent one newsletter in spring and another a month later with a different subject line. The second drew somewhat more opens, and he is unsure whether that gap justifies changing his style. The compare-email-campaigns skill in the Email Marketing for GoHighLevel plugin, listed in the Claude marketplace, addresses this. It compares two or more email campaigns on four measures: opens, clicks, unsubscribes and bounces. Its description adds that it will "say honestly whether the difference means something," which is the part the agent needs, since he has already seen that the numbers differ. The skill is meant for questions about which newsletter or subject line worked better. Because it handles more than two campaigns, he could include a third newsletter in the same comparison.